**First time building an agent with Claude, and money is tight. Which model do I begin with, and when do I step down?**

Begin with Claude Opus 5.6, the recommended starting point for most workloads. Once the agent works, experiment in two directions: try a lower effort level, or try a lower-cost model, namely Claude Sonnet 5.6 or Claude Haiku 5.5.

Judge each experiment by the cost per completed task. The price list tells you that Claude Opus 5.6 costs $4 USD per million input tokens and $20 per million output tokens, against $2 and $10 for Claude Sonnet 5.6. To choose, run the same tasks on each configuration and divide the spend by the number of tasks that were finished.